An outdated knowledge base article can end up in one of two final states: Archived, where it is kept for reference although no longer relevant, or Retired, where it is taken out of the knowledge base altogether. Earlier on, it is a Draft awaiting review, then Published for customers, and it may be marked Needs update when a product change, feedback or age calls for revision. Those five stages make up the article lifecycle in `/kb-article`, the knowledge base skill in Anthropic's customer-support plugin (knowledge-work-plugins repository).